**Curriculum note: where tools appear in "Claude with Google Cloud's Vertex AI"**

Tools come up in three separate modules of the Claude Academy course "Claude with Google Cloud's Vertex AI", and the surrounding lessons differ each time. A team planning its study of tools should look at all three.

The fullest treatment is "Tool use with Claude". Its core lessons cover tool functions, tool schemas, handling message blocks and sending tool results. It goes on to multi-turn conversations with tools and to using multiple tools. Four more lessons take narrower subjects, namely the batch tool, tools for structured data, the text edit tool and the web search tool.

Tools return in the "Model Context Protocol" module, whose name is shortened to MCP, through the lesson "Defining tools with MCP". That lesson sits among others on MCP clients, the server inspector and implementing a client. Tools are one of three things that this module teaches you to define. Resources have lessons on defining and on accessing them, and prompts have lessons on defining them and on using them in the client.

The third appearance is "Agents and tools", a lesson in the "Agents and workflows" module. Ahead of it are the lessons on parallelization, chaining and routing workflows. Environment inspection follows it, and after that comes a comparison titled "Workflows vs agents".